# Two ways to deliver an organization's plugin to Claude users

An organization on a Team or Enterprise plan that has built its own plugin has two delivery routes, and they reach different people. The first is organization settings on claude.ai. The second is Claude Code managed settings, the settings an organization delivers to its developers' machines.

The claude.ai route is tied to accounts. Once the organization adds the plugin there, members have it on their claude.ai account, which makes it available in chat, in Cowork and in any Claude Code session that syncs from that account. Nobody outside the organization sees a plugin added this way. Making a plugin public is a separate action: the organization publishes it to the directory.

The managed settings route is tied to machines. Claude Code installs the plugin on every machine that receives the settings, so the question for this route is which computers get the settings rather than which accounts hold the plugin.

The routes also differ in how much of the plugin runs. A plugin is made of components, and a copy installed through Claude Code managed settings loads all of them. A copy delivered through claude.ai organization settings loads a set of components that depends on the surface, meaning the place where the member uses it, such as chat or Cowork. Two colleagues can therefore receive the same plugin and have different components active, one because managed settings installed it in Claude Code and the other because they use it in chat.